# Worked example: supplying an LLM gateway with short-term keys for Claude Platform on AWS

A team routes Claude traffic through an LLM gateway that sends bearer tokens but cannot sign requests with AWS Signature Version 4 (SigV4). A separate issuer process holds the AWS credentials. Rather than provision a long-lived key in the AWS Console, the team has the issuer generate short-term API keys, which are time-limited tokens derived from its credentials, and hand them over. The same pattern fits a serverless function or another bearer-only tool.

**Permissions.** The issuer's IAM principal is the one that needs the grants for API key authentication:

- `aws-external-anthropic:CreateInference` on the workspace
- `sts:GetWebIdentityToken`
- `sts:TagGetWebIdentityToken`
- `aws-external-anthropic:CallWithBearerToken`

The first three are also required of SigV4 principals. The last is the addition for API keys.

**Lifetime.** The cap is the smallest of the requested duration, the credentials' remaining validity and 12 hours. The default is 12 hours.

| Requested | AWS credentials expire in | Lifetime cap |
| --- | --- | --- |
| default | 20 hours | 12 hours |
| 24 hours | 20 hours | 12 hours |
| 2 hours | 20 hours | 2 hours |
| default | 1 hour | 1 hour |

The last row shows why the team cannot assume a 12-hour schedule.

**Rotation.** Renewal is the team's responsibility. Anthropic's SDK offers no automatic refresh for these keys, so any component using the SDK client needs a newly generated token and a newly constructed client once the old token expires.